Devon looks after a Slack channel for lab equipment questions. It sits silent for long stretches and then floods during grant season, and he wants Claude following along through both.

The Claude Tag setting involved is **How Claude participates**, which each channel has. Its default option, **Respond automatically**, lets Claude reply to a message it judges warrants a reply, but under that option Claude can stop reading the channel. **Always awake** is the better fit for Devon. Claude decides on replies just as it does under **Respond automatically**, so it still answers only the untagged messages it judges worth answering. The difference is that it keeps reading the channel no matter how quiet or how busy the traffic becomes. Anyone who needs a guaranteed answer should still include `@Claude` in the message.